When Anthropic has verified the identity of a plugin's developer, the Claude marketplace shows the developer tier "Verified" on that plugin's listing. One plugin carrying this tier is filed under the Marketing, APIs and Websites categories and offers read-only marketing and advertising analytics. It is Adspirer Marketing Analytics, from the developer Adspirer.